**Why the install page asks for more than a review needs**

Someone approving permissions on GitHub while setting up Claude Code's Code Review may notice that the request covers more than a pull request review uses. The reason is sharing: one permission set serves several Claude features, with GitHub Actions as an example, and Code Review draws on only part of it. The app that asks for this shared set is the Claude GitHub App.